**Turning a Zoom frame into an image file**

Producing a PNG from a Zoom Windows Meeting SDK frame with OpenCV means packing its three planes into one matrix and converting it to BGR. The matrix is `CV_8UC1`, with `height + height/2` rows. Y starts at offset 0, U at `width * height`, and V at `width * height * 5/4`. `cv::cvtColor` performs the conversion and `cv::imwrite` writes the result. The Zoom plugin's raw video capture guide calls this routine `SaveAsPNG`.

```cpp
cv::Mat yuvImage(height + height/2, width, CV_8UC1);
memcpy(yuvImage.data, data->GetYBuffer(), width * height);
memcpy(yuvImage.data + width * height, data->GetUBuffer(), width * height / 4);
memcpy(yuvImage.data + width * height * 5/4, data->GetVBuffer(), width * height / 4);

cv::Mat bgrImage;
cv::cvtColor(yuvImage, bgrImage, cv::COLOR_YUV2BGR_I420);
cv::imwrite(filename, bgrImage);
```